**Rotating the token for a company gateway**

A gateway operator wants to issue tokens that expire, but the token she configured for the Claude add-in in Office never changes on users' machines.

Claude for M365 holds a gateway token or API key that an administrator configures until the administrator changes it. One issued centrally is distributed to every user's device and should be handled like any other shared secret.

A gateway token that comes from a bootstrap endpoint, from which the add-in fetches the token itself, suits expiring tokens because it gets fetched again at defined moments. The add-in fetches it each time it loads. It fetches shortly before any expiry that the endpoint declares, and then at growing intervals while that fetch keeps failing. It also fetches again after the gateway rejects a request as unauthorized.